`sandbox_egress_restricted` is an error code that the Claude API's Create Workspace Member endpoint can return. That beta endpoint, `POST /v1/organizations/workspaces/{workspace_id}/members`, adds a user to a Workspace with a given role. The code comes with HTTP status 403, and it is delivered in the response body as the value of the field `error.details.error_code`.